**Host-plus-methods allow entry in the Claude Tag API**

An allow entry that names a host and lists methods is how a Claude Tag Bundle lets only some HTTP methods through to that host. The entry below admits `GET` and `HEAD`. It isn't an absolute limit, because a request with a different method still goes through if a credential or another allow entry matches it. The Claude Tag API is in beta and is offered to Claude Enterprise organizations only.

```json
{"match": {"hosts": ["files.example.com"], "methods": ["GET", "HEAD"]}, "action": {"type": "allow"}}
```